**Q: On Microsoft Foundry, what decides where my Claude Sonnet 5.6 prompts get processed? And is "Hosted on Azure" something everybody can pick?**

The hosting option decides it. Deploy Claude Sonnet 5.6 on Microsoft Foundry with **Custom settings** and choose a hosting option there; that choice determines where your prompts are processed.

**Hosted on Azure** is the default, but it comes with two limits. It isn't available to every Azure subscription, and it doesn't support some features. Confirm that your subscription can use it and that the features your application needs work with it before you commit. The model ID for Claude Sonnet 5.6 on Microsoft Foundry is `claude-sonnet-5-6`.